The earlier computer use tool versions, `computer_20251124` and `computer_20250124`, give Claude screenshot, mouse, and keyboard control of a desktop and remain available in beta. Neither works without its matching beta header, which must accompany every request: `computer-use-2025-11-24` for `computer_20251124`, and `computer-use-2025-01-24` for `computer_20250124`. Developers look up the parameters for both versions in the beta Messages API reference. The newer `computer_toolset_20260801` toolset is sent with no beta header.